Claude Opus 5.5 is Anthropic's best Opus model for vision, the company said on November 12, 2026. Anthropic states that it reads dense documents, charts, screenshots, and diagrams accurately, which makes it reliable for pulling data out of documents. In a comparison Anthropic reported, Opus 5.5 at its lowest effort setting read values off dense charts more accurately than Claude Opus 5 did at its highest effort setting.